A check for a Claude Enterprise MCP tunnel may give commands for Helm and Docker Compose only, while your install was deployed another way. If that way was Argo CD or `kubectl apply`, Kustomize included, look first for directions specific to your tool or a step that states an exception. Finding neither, use the Helm version of the check. With a research preview tunnel, the checks are valid only on release 3.0.0 and newer.